**claude.ai connectors and event subscriptions in Claude Code**

A claude.ai connector can't yet serve as the source of an event that Claude subscribes to in Claude Code. What does qualify is an HTTP server or a stdio server that the user has added to Claude Code, whether by running `claude mcp add` or by listing it in `.mcp.json`, provided it is on revision 2026-07-28 of the Model Context Protocol. This server rule is one of the requirements for MCP events, which is in public beta and needs Claude Code v2.1.345 or newer.